Seconds after spotting a newly served Access Transparency event, a client that requests its proof may get `404`. One cause is timing: no published checkpoint reaches the event's position in the transparency log (beta) yet, so there is nothing to prove inclusion against. Each time the log grows, a fresh signed checkpoint is published, and the covering one normally lands very shortly after the event shows up. Build a short delay and a retry around `GET /inclusion`, the Compliance API endpoint that returns the inclusion proof for one event.